Renewal briefs that once took hours per account now take minutes, are fully automated, and can be seen in HubSpot, according to one of Anthropic's customer stories. The same story describes a one-week prototype of a customer dashboard running on real data, which gave engineers room to work on the production version. Both results belong to OpusClip, the AI video clipping platform, and were achieved with Claude Code.